Every source file in Kenji's Windows project compiles, but the final build step stops because it can't find the Zoom library it is supposed to attach.

These are linker errors, shown as `LNK2019: unresolved external symbol` or `Error: Cannot open file 'sdk.lib'`. The Zoom plugin in Anthropic's knowledge-work-plugins repository gives the fix in its checklist for the Zoom Meeting SDK on Windows. Kenji right-clicks the project in Visual Studio, opens Properties, and sets Configuration to All Configurations and Platform to x64. Under Linker → General → Additional Library Directories he adds the SDK's library folder:

```
$(SolutionDir)SDK\x64\lib
```

Under Linker → Input → Additional Dependencies he adds `sdk.lib`. One setting tells the linker where to look, and the other names the library to link.